`claude-lock.json` records the resource IDs in the claude-quickstarts webhook demo, keyed by the file that declares each resource. The `env_...` ID of the environment is read with:

```sh
jq -r '.resources["./environments/webhook-demo.yaml"].id' claude-lock.json
```

The agent's ID comes from the path `.resources["./agents/webhook-demo.md"].id` in the same file. The environment key is obtained separately: it is minted in the Console under Environments, then the environment, then Keys.